`egressProxyUrl` (Proxy server URL) in Claude Desktop on 3P expects the address of an HTTP proxy for the app's and the agent's traffic. Two kinds of value are rejected. The first is a SOCKS proxy. The second is a URL with embedded credentials, meaning a user name and password written into the address in the form `user:pass@`.